**Q: What's the real damage if a web page tricks my computer use agent into following its instructions?**

That attack is called prompt injection, and the damage is real-world action. Anthropic's May 2026 article "Best practices for computer and browser use with Claude" warns that an agent able to click, type and navigate can be manipulated into doing things such as filling out forms, downloading files or navigating to malicious URLs. Anthropic also says the risk scales with progress: as computer use agents become more capable and more widely deployed, prompt injection becomes a correspondingly more serious risk. For that reason Anthropic calls robust defenses against these attacks essential for any production deployment.